Async tools used on self-hosted Claude Managed Agents 0.20.0 create a cleanup task ahead of a redeploy to an older release. A session that uses them can have its turns fail once the older release is in place. Each of these sessions therefore gets two steps while 0.20.0 is still running: it is allowed to finish, and afterward it is archived.